A tooling engineer at a game studio is building a Java coding helper that lets Claude view and change files, and he wants tool calls streamed in fine detail. Copying a snippet, he finds that his SDK, version 2.1.0, has one file-editing tool but lacks the newer one the snippet names.

The Anthropic Java SDK added these in two steps. Version 2.1.0 (2025-06-11) brought support for the `text_editor_20250429` tool and for `fine-grained-tool-streaming-2025-05-14`. Version 2.3.0 (2025-08-05) followed with support for the `text_editor_20250728` tool. On 2.1.0 he can use `text_editor_20250429` and fine-grained tool streaming. To use `text_editor_20250728`, he has to upgrade to 2.3.0, and he should know that this release also removed older deprecated models.